**Letting Claude correct a bad tool call**

To give Claude the chance to fix a call, tell it what was wrong. Say a `get_weather` tool lists `location` as required in its `input_schema`, and your validation finds that Claude left it out. In the next Claude Messages API request, answer that `tool_use` block with a description of the problem:

```json
{
  "type": "tool_result",
  "tool_use_id": "toolu_01A09q90qw90lq917835lq9",
  "content": "The call to get_weather is invalid: location is required",
  "is_error": true
}
```

With that information, Claude is able to attempt a corrected call. The mechanism is an ordinary `tool_result` block marked `"is_error": true`.